Multi-step read-only analysis in the Adspirer Marketing Analytics plugin for Claude is assigned to an agent. That agent draws on the plugin's Analytics skills to coordinate marketing-analytics reporting, attribution and funnel diagnosis, working across both ad platforms and web analytics, all of it read-only. Adspirer calls this component `adspirer-analytics-agent`.